Each destination that the Claude Enterprise MCP tunnel stack sends traffic to needs a route name paired with an address made of a scheme, a host and a port. A URL that ends in a path doesn't fit this form, so only the `scheme://host:port` part is written. These pairs are the entries of the `routes` map in the `mcp-proxy` configuration. No default exists for that map, and it's the single setting the proxy requires.